**Q: What kind of value does the `file:` argument expect when uploading a spreadsheet export for Claude Managed Agents from PHP? A filename string, the contents, something else?**

Give it an `Anthropic\Core\FileParam`. The static method `FileParam::fromResource` wraps an open PHP file handle, the kind that `fopen` returns, together with the file's `contentType`. For a CSV export, the content type is `text/csv`:

```php
use Anthropic\Core\FileParam;

$csvPath = 'orders.csv';
$file = $client->files->upload(
    file: FileParam::fromResource(fopen($csvPath, 'r'), contentType: 'text/csv'),
);
echo "File ID: {$file->id}\n";
```

Pay attention to the receiver. This upload is called on `$client->files`, whereas the session that will use the file is created through `$client->beta->sessions`. Keep `$file->id`, since that ID is what the session's `resources` list refers to when the file is mounted.